**Advice Column: "My Context Is Huge and Every Trim Costs Me Reasoning"**

*My Claude API agent runs Claude Fable 5.1 for hours. I summarize in the background, drop the oldest turns on a rolling basis, and clear stale tool output to save money. What should I keep?*

Claude Fable 5.1 has preserved thinking, which invalidates every `thinking` block after an edited point in the conversation. Your three habits fall into two severity tiers.

Clearing old tool results for cost is Tier 4 prefix surgery, alongside snipping history and removing content after a cache breakpoint. Nothing works around it, so stop. Keep one carve-out: secrets, personal data and injected text still get removed.

The other two are Tier 3, meaning they recur. Your background summarizer, where a second request drafts the summary during the session and it is swapped in afterward, becomes append-only with the `compact-2026-09-04` beta for on-demand compaction. So does compaction that keeps a tail of recent turns. Without the beta, those two, rolling truncation and a pinned document rewritten each turn all lack an append-only client-side form. You can send `drop_block` from the swap onward or strip the thinking out of the kept turns, and the recommended shape is simple, synchronous compaction. Treat `drop_block` as a stopgap: dropped blocks aren't billed, but re-created reasoning can raise output tokens.

Get numbers before choosing. The Claude API skill's `shared/preserved-thinking-migration/drop_block_probe.py` replays a captured conversation with the controls on and records what was dropped and why, by turn and by conversation. It is dependency-free Python 3, wants credentials only for live modes, and never prints them.